`user_id` is an optional field on rows of the Claude API's Get Skill Usage response, which is available to organizations on a Claude Enterprise plan using an API key with the `read:analytics` scope. It holds a tagged user identifier, such as `user_...`. The field is present only when the request grouped by `user_id`, as in this call:

```
GET /v1/organizations/analytics/skills?group_by[]=user_id
```